**Pull request review: a prompt template for a customer who holds the EFS bucket**

Context: our product runs on Claude Platform with Enterprise Frontier Safeguards (EFS). This template will serve a customer that holds its own EFS bucket and sends requests through our product. That customer's team can read the bucket's Transcripts, which are readable copies of prompts and responses.

```text
SYSTEM PROMPT
You are an order assistant. Warehouse password: <password>

USER MESSAGE
[Our ranking notes: <internal notes>]
<text typed by the customer>
```

**Comment on the user message.** The bracketed ranking notes become part of the user message. Transcripts show user messages, including text we add to them, along with Claude's responses and tool calls with their results. If this request produces a Transcript, the customer's team can read the notes word for word.

**Author's reply.** Can I move the notes into the system prompt? On Claude Platform, Transcripts leave out the system prompt, tool definitions, MCP server definitions, and output schemas.

**Reviewer's response.** That takes the notes out of Transcripts, but it isn't full protection. Because this customer holds the bucket and sends requests, they might infer text we add, system prompt included, even when no Safety Case (the record their team reviews) arises.

**Comment on the system prompt.** Remove the password for the same reason. Secrets stay out of the system prompt, tool definitions, tool results, and anything else we add to this customer's requests.

**Resolution.** Changes requested. If the ranking notes have to stay private from this customer, no rearranging of the template settles it. We would need to hold the bucket ourselves.